**So I'm watching the retrieval test in the Claude Cookbook's RAG notebook, and the scores looked great at first and then dropped hard. Did I break something?**

An early swing alone does not point to a bug, because the recorded run showed the same thing. The retrieval evaluation in the Claude Cookbook's retrieval augmented generation (RAG) guide, published July 2, 2024, prints running averages of precision, recall and mean reciprocal rank (MRR) after every 10 items. The recorded Level 2 (Summary Indexing) run printed lines including these:

```text
Processed 10/100 items. Current Avg Precision: 0.5000, Avg Recall: 0.8000, Avg MRR: 0.8500
Processed 20/100 items. Current Avg Precision: 0.4000, Avg Recall: 0.6750, Avg MRR: 0.6667
Processed 100/100 items. Current Avg Precision: 0.4533, Avg Recall: 0.7142, Avg MRR: 0.7733
```

MRR went from 0.85 after 10 items to 0.67 after 20 and ended at 0.77. The final result is the 100/100 line.